**Lab: Count Content Block Deltas in One Claude API Request with C#**

**Goal.** Ask `claude-opus-5-6` for a haiku through the Claude API C# SDK, tally the content block delta events (the incremental pieces of the reply's content), and finish with the complete `Message`, all from a single request.

**Setup.** Import `Anthropic`, `Anthropic.Helpers` and `Anthropic.Models.Messages`. Describe the request with `MessageCreateParams`, giving it a model, a `MaxTokens` value of 64000 and one `UserMessageParam`. The variable `client` stands for your SDK client.

```csharp
using Anthropic;
using Anthropic.Helpers;
using Anthropic.Models.Messages;

var parameters = new MessageCreateParams
{
    Model = "claude-opus-5-6",
    MaxTokens = 64000,
    Messages = [new UserMessageParam { Content = "Write a haiku" }]
};

var deltaCount = 0;
var aggregator = new MessageContentAggregator();
await foreach (RawMessageStreamEvent streamEvent in client.Messages.CreateStreaming(parameters).CollectAsync(aggregator))
{
    if (streamEvent.TryPickContentBlockDelta(out var delta))
    {
        deltaCount++;
    }
}
Message message = aggregator.Message();
Console.WriteLine(deltaCount);
```

**What to observe.** Two things happen during the loop. Your code inspects each event, and the `MessageContentAggregator` attached by `.CollectAsync(aggregator)` gathers those same events as they are read. That arrangement lets a program handle a stream live and still receive the whole message. Once the loop ends, `aggregator.Message()` supplies the final `Message` that the SDK built.

**Extension.** Add a counter for every other kind of event. The remaining methods on `RawMessageStreamEvent` are `TryPickStart`, `TryPickDelta`, `TryPickStop`, `TryPickContentBlockStart` and `TryPickContentBlockStop`. None of the six names carries a `Message` or `Raw` prefix, so type them exactly as given here.